**Q: Finance wants a history of our Claude plan and seat changes. Can I get that out of the Compliance API?**

Yes, from `GET /v1/compliance/activities`. Plan events are `subscription_started` (a new Team or Enterprise subscription), `subscription_upgraded` (for example Team to Enterprise) and `subscription_renewed`. Cancelling shows as `subscription_cancellation_scheduled`, which is set for the end of the billing period, and undoing that shows as `subscription_resumed`.

Seats have three types: `subscription_quantity_updated` for a change in contracted seat quantity, `seat_tiers_purchased` when tiers are bought or upgraded, and `seat_tier_changes_cancelled` when scheduled seat tier downgrades are called off. List the ones you need in `activity_types[]`.